**Interrupted turns in Claude Desktop SSH remote sessions**

An interrupted turn (a stretch of Claude's work cut off before it finished responding) can be continued by Claude Desktop on its own while it is connected to the SSH host, even with no one at the device. The continued turn runs in the session's permission mode. There is an exception: if Claude Desktop knows that the host's unattended time limit, available on Linux hosts with version 6.6395.0 or later, ended the turn, it waits for the user instead.